# Firewall change request: egress rules for an MCP tunnel on Claude Platform

**Purpose.** The platform team is deploying an MCP tunnel on Claude Platform (research preview) so that Claude can call Model Context Protocol (MCP) servers inside our private network. Two components will run inside that network, and together they are called the tunnel stack.

- **cloudflared** is Cloudflare's open-source tunnel connector. It opens outbound-only connections to the tunnel edge and carries encrypted traffic from Anthropic to the proxy.
- **The proxy** is Anthropic's routing component. Anthropic's inner TLS session ends here. The proxy checks that each upstream IP address falls within an allowed range and uses the hostname to choose which upstream MCP server receives the request.

**Rules requested.**

| From | To | Port and protocol | Needed for |
| --- | --- | --- | --- |
| Setup component | `api.anthropic.com` | 443 TCP | Provisioning and token rotation |
| cloudflared | Tunnel edge: `198.41.192.0/19` and `2606:4700:a0::/44` | 7844 TCP and UDP | Runtime |
| Proxy | Our upstream MCP servers | Ports as configured on each server | Runtime |

**Notes for the approver.** The cloudflared rule covers both TCP and UDP on port 7844. The rule for `api.anthropic.com` should stay in place after installation, because token rotation uses it as well as provisioning.

**Out of scope.** These rules apply only to the Claude Platform tunnel. If staff later want to reach the same servers from claude.ai, that requires a separate MCP tunnel in Claude Enterprise. That tunnel has its own network requirements and security model, so it will need its own request.